**On the MCP tunnel page I see an eye, a copy icon and a rotate button near the token. What does each do, and is clicking them logged?**

Those controls are in the **Connection** section of the tunnel's detail page in the Claude Console. The token is the secret that your tunnel stack, the software running inside your network, dials in with.

- **Eye icon (Show token):** fetches the token.
- **Copy icon:** copies it so you can put it in the tunnel stack's secret store.
- **Rotate token:** invalidates the current token and issues a new one.

Your organization's Compliance API activity log records each reveal and each rotation. Rotating requires the admin role. MCP tunnels on Claude Platform are in research preview.